`SKILL.md` is the file inside each skill's folder in Skills, the Claude API feature for task-specific agent instructions. Its full text is not in context by default. What sits in context is the skill's description, and Claude reads the whole `SKILL.md` when the task calls for it. An agent can thus have detailed instructions available while its fixed context holds only the descriptions.